A wine importer generates long regional tasting guides in bulk. Hoping to continue the ones that stop early, its developer added a beta header to the first submission and changed nothing else.

Resumable Messages, the Claude API beta that lets a paused turn continue from a token, takes two settings in the Message Batches API, and they live at different levels. At the batch level, the `resumption-2026-10-08` beta header goes on the creation call for each batch, including follow-up batches. SDK users call the beta batch methods. At the request level, every request that might need resuming enables the feature inside its own `params`:

```json
"params": {
  "model": "claude-opus-5-6",
  "max_tokens": 32768,
  "messages": [ ... ],
  "resumption": { "type": "enabled" }
}
```

The importer adds that last field to each guide request and sends the header on every batch it creates.